**Cutting wait time and spend on easy requests**

Short, undemanding jobs such as rewording a button label rarely need Claude's most thorough work, and users waiting on a reply notice every delay. For tasks that are simple, or where speed matters most, the Claude API offers a level that can significantly reduce response times and costs by giving up some capability. On Claude Sonnet 5 and Claude Sonnet 4.6 it is the level meant for high-volume or latency-sensitive workloads. Request it in the Messages API by setting `output_config.effort` to `low`.